**When a linked customer's access token stops working**

An OAuth access token for a linked customer can run past its expiry, be superseded by a refresh, or be revoked. Once any of these happens, your app has two remedies: retry with the customer's most recent access token, or refresh the OAuth tokens to get a new one. In Claude Platform linked billing (beta), where such a token bills Claude API requests to the customer's organization, the sign of a dead token is HTTP status 401 with the error type `authentication_error`.